**Q: If my Canva carousel template has three image slots and I supply one photo, the other two just get dropped, right?**

No. According to the gotchas file for the social-content-engine skill in Anthropic's small-business plugin, unfilled slots silently render Canva's stock landscape graphic, generic clouds and green hills where product photos should be. Multi-image social templates such as Instagram carousels and product grids can have 3+ image slots, and the design looks "complete" until the owner opens it. In the file's bad example, slide 1 is populated while slides 2-3 both show identical generic landscapes.

This concern covers only social templates with multiple image slots. Email rows on the calendar skip Canva entirely in that skill.